**Questions and Answers About the Maven Bio Connector**

*What happens if I know a drug only by an internal code?*
Maven Bio, a plugin listed in the Claude marketplace, resolves internal codes, aliases and messy names to canonical entities, meaning the single standard record for each drug, company or other item. The listing's example pairs "AZD6738" with "ceralasertib," and both names lead to one drug.

*Can it show who is competing in a disease area?*
The listing names competitive landscaping by indication as a capability. Results can be grouped in three ways: by phase, by company or by mechanism.

*Does it produce numbers as well as lists?*
Yes. Counts and aggregations across the entity graph, Maven Bio's network of linked records, appear among the connector's listed capabilities.

*How do I sign in?*
Sign-in uses OAuth 2.1 against your existing Maven Bio identity, according to the listing.

*Can Claude change data in Maven Bio through the connector?*
The listing says the Maven Bio MCP (Model Context Protocol) server enforces read-only access.

*What other controls does the server apply?*
Two more are stated in the listing. The server authenticates every call, and it enforces response limits.